One slot per artifact is the rule for eval traces in the claude-api skill: an output goes into `Turn.attachments` exactly one time, with no duplicate screenshot and no reliance on a fenced copy. The full report viewer is built around this. On an assistant turn without attachments, a fenced `svg`, `html` or `json` block in `content` can be rendered inline with no setup. As soon as a turn carries attachments, the viewer hides that control, the "> Render" toggle.